**Looking for `runOne()` or similar in the TypeScript and Go SDKs. My host poller has claimed the work; the container just has to process that single item. Self-hosted Claude Managed Agents.**

`EnvironmentWorker` has no `run_one()`-style method. The one you want is `handleItem()` in TypeScript and `HandleItem` in Go, which services one already-claimed work item without polling.

TypeScript, where `controller` is aborted on SIGTERM or SIGINT:

```typescript
new EnvironmentWorker({ client, workdir: "/workspace", signal: controller.signal }).handleItem()
```

Go, where `ctx` comes from `signal.NotifyContext`:

```go
environments.NewEnvironmentWorker(client, environments.EnvironmentWorkerOptions{Workdir: "/workspace"}).HandleItem(ctx, environments.HandleItemOptions{})
```

Neither call is given IDs. The session, work and environment IDs fall back to `ANTHROPIC_SESSION_ID`, `ANTHROPIC_WORK_ID` and `ANTHROPIC_ENVIRONMENT_ID`, and the per-session secret falls back to `ANTHROPIC_WORK_SECRET`, so forward those variables into the container.